Fetching a plugin catalog, or an archive from the same origin, can call for HTTP headers such as a short-lived token. Since version 2.1.238, Claude Code can run a command to mint them, configured on a url marketplace or a catalog entry. For a catalog entry, the command is displayed first and executes only during install or update of that plugin; `claude plugin install/update` prompt `[y/N]`, and `-y` can be passed instead. The field that holds the command is `headersHelper`.